**Security settings as the limit on prompt injection**

The security settings of a Claude Managed Agents (beta) deployment limit the effect of a prompt injection attempt that succeeds. Prompt injection happens when instructions hidden in content that an agent reads end up steering the agent. Claude, on the models that Managed Agents supports such as `claude-opus-5-6` and `claude-sonnet-5-6`, is inherently resilient to it. Model behavior is not a security control, however, so the settings are still needed.